Service role, IAM assumed role and bearer token are the three authentication paths that Claude in Amazon Bedrock (the `bedrock-mantle` endpoint) supports. The Bedrock service role is the recommended one. Bearer tokens rank last, since AWS advises signing requests with temporary AWS credentials whenever that is possible, and a bearer token skips signing. Pick the path that best matches your security requirements.